# CloudFormation and Terraform across the life of an EFS bucket

With customer-owned storage for Enterprise Frontier Safeguards (EFS, in beta), Anthropic accesses your Amazon S3 bucket through IAM roles that you can deploy with CloudFormation or Terraform. The tools follow similar rules when you add a bucket and differ when you remove or restore access.

## Adding a replacement bucket

Each bucket gets its own deployment: a separate stack in CloudFormation, a separate folder in Terraform. Repointing an existing stack at the new bucket is the mistake to avoid, since Anthropic then loses access to the old bucket while it still contains your data.

## Removing access

Removal is the last step of retiring a bucket. It comes after the storage destination's delete finishes or your Anthropic account team tells you to go ahead.

In CloudFormation, you delete the bucket's stack, and the bucket and its key are kept. Find the name in your deploy command. It is `anthropic-storage-<RoleDigest>`, unless the setup uses fixed role names, where it is `anthropic-storage-<organization ID>`.

In Terraform, you remove only the roles and their policies so that the data is kept. The Terraform file's header contains the removal command. Run it in that file's folder with the region and values from setup. Warnings about `-target` are normal. Type `yes` only when the plan lists nothing but `aws_iam_role` and `aws_iam_role_policy` resources.

## Getting access back

Here the tools diverge. Applying the Terraform configuration later creates the roles again. Deploying the CloudFormation template a second time doesn't restore Anthropic's access, so after you delete the stack, contact your Anthropic account team before selecting that bucket for any workspace.